# Side by side: an EFS bucket for an organization and one for a single customer

The CloudFormation template for Enterprise Frontier Safeguards (EFS) storage on Amazon S3 serves two situations. Either an organization stores data for itself, or the bucket belongs to one customer of a company that offers Claude to its own customers.

| | Whole organization | One customer of a company |
|---|---|---|
| `UserProfileId` | Empty (the default) | Required; `uprof_` plus 1 to 58 letters, digits and `_` |
| Calls the roles accept | Those Anthropic makes for the organization named by `OrganizationId` | Only those Anthropic makes for that customer |
| `RoleDigest` source | The Console's value or the printf command | The printf command |
| Who presses "Test setup" | The deployer, in the Claude Console | The company that registers the bucket |

An empty `UserProfileId` in the second situation is a real hazard: the roles would accept organization-wide calls, which can include the company's other customers.

The digest input differs by one segment:

```bash
# one customer
printf %s 'anthropic-efs:<OrganizationId>:<UserProfileId>/<BucketName>' | sha256sum | cut -c1-20
# whole organization
printf %s 'anthropic-efs:<OrganizationId>/<BucketName>' | sha256sum | cut -c1-20
```

On a Mac lacking `sha256sum`, substitute `shasum -a 256`. Any other digest leaves Anthropic unable to locate the roles.

Both situations run `aws cloudformation deploy` with `--stack-name anthropic-storage-<RoleDigest value>`, `--capabilities CAPABILITY_NAMED_IAM`, and `OrganizationId`, `BucketName` and `RoleDigest` in `--parameter-overrides`. The region is us-east-1 unless the Console shows another. The single-customer command ends with an extra pair such as `UserProfileId=uprof_011CZkZCu8hGbp5mYRQgUmz9`.

A customer whose bucket is registered by another company sends that company its AWS account ID, bucket name and region first, deploys under the same bucket name, then reports completion. Wherever the template mentions the Console or Anthropic, that customer asks the company instead.